**Q: I stumbled on a repo called anthropics/riv2025-long-horizon-coding-agent-demo. What is it, and is anyone still working on it?**

It holds an autonomous coding agent that builds full-stack applications from GitHub issues, using AWS Bedrock AgentCore and the Claude Agent SDK. It was built for the AWS re:Invent 2025 demo.

Nobody maintains it now. The repository is archived, and its README says the code is provided as-is for reference, with no further updates, bug fixes or security patches, and that issues and pull requests will not be reviewed. Anyone adapting it is told to treat it as a starting point, not a production-ready template, and to review the IAM policies, the agent's command allowlist and the test-verification gates before deploying to an account with real workloads or data.